An admin deciding which tools to connect first for Claude's oncall work in Slack has a rough priority order to follow. A code host comes first and metrics/monitoring second. Error tracking is third, followed by paging/incidents, then tickets, then runbooks/docs. Feature flags and a status page close the list. This ranking appears in the "Works best with" table of the claude-tag-oncall README in the anthropics/claude-tag-plugins repository, which introduces it with the words "roughly in priority order."